**Q: If I pass just an agent ID string when creating a Managed Agents session, the response's `agent` field echoes that string back, doesn't it?**

It doesn't. Create Session (`POST /v1/sessions`, beta) accepts a short form such as `"agent": "agent_011CZkYpogX7uDKUyvBTophP"`, but the returned session's `agent` field is an object with the full agent definition: `id`, `name`, `description`, `version`, `model`, `system`, `tools`, `skills`, `mcp_servers`, `execution_identity` and `multiagent`. Part of it looks like this:

```json
"agent": {
  "id": "agent_011CZkYpogX7uDKUyvBTophP",
  "name": "My First Agent",
  "execution_identity": {"type": "service_account"},
  "multiagent": null,
  "type": "agent",
  "version": 1
}
```

Type that field as an object in your client. Because an ID string pins the latest version for the session, `agent.version` tells you which version the session got.